Nadia gave her agents far more time to respond, yet her Claude Code job still fails with `agent lost its reply on all 6 attempts`.

In a dynamic workflow, a script that orchestrates many subagents, two similar errors call for different fixes. The stall window is how long Claude Code waits for an agent's output before ending the attempt.

- `agent stalled on all 6 attempts`: each attempt stayed silent for the entire window. Lengthen the window if the work really keeps the agent quiet that long.
- `agent lost its reply on all 6 attempts`: each response stream went silent, and a streaming idle watchdog ended it before the window ran out. A longer window doesn't help.

Nadia has the second error, so the relevant setting is `CLAUDE_STREAM_IDLE_TIMEOUT_MS`, which sets that watchdog's timeout.